**Q: Am I right that MyBills AI pulls the bill from the billing company itself and then shows the details in the Claude chat?**

Yes. MyBills AI, a Claude marketplace plugin for household bills in India, fetches the bill from the company that issued it. It then displays three details in the chat: the amount, the due date and the name on the bill. Before that, you type the bill type or company (or attach a photo or PDF of the bill), pick your company from a numbered list, and send the number on your bill. The lookup applies to electricity, water, piped gas, mobile postpaid and broadband bills.